**`report_completeness(asm, expected_fields)`**

`report_completeness` is an example Python function in the ASM schema overview of the instrument-data-to-allotrope skill, part of Anthropic's bio-research plugin. It exists because not all instrument exports contain all fields of the Allotrope Simple Model (ASM), a JSON standard for laboratory instrument data. The function gathers the fields present in `asm` into a set named `found`, subtracts that set from `expected_fields` to get `missing`, and returns a percentage: the count of found fields divided by the count of expected fields, times 100.

```python
def report_completeness(asm, expected_fields):
    found = set(extract_all_fields(asm))
    missing = expected_fields - found
    return len(found) / len(expected_fields) * 100
```